**Q: I've automated a read-then-write of Claude Tag Bundle repositories. The GET omits some access, but my understanding is that posting my lists back won't wipe what I couldn't see. Do I have that right?**

Yes, with one exception. These are beta organization endpoints in the Claude API, and both use the path `/v1/organizations/claude_tag/bundles/{bundle_id}/repositories`. The GET leaves out access to a personal account's repositories and access that Claude's GitHub App cannot use now. The POST, Update Bundle Repositories, leaves access that a read does not return as it is.

The exception involves an `owner/*` entry. Adding `owner/*` removes access to a repository that Claude's GitHub App no longer reaches in that GitHub organization.